**One upgrade for two wishes**

A public library's events assistant uses Claude's web fetch tool, defined long ago as `web_fetch_20250910`. The developer now wants two things: an option to skip stored copies of branch calendars, and API responses without raw calendar text that code has already processed.

Each control depends on the tool version. `use_cache`, which decides whether cached content may be returned, needs `web_fetch_20260309` or later. `response_inclusion`, which decides whether fetch results consumed by a completed code execution call appear in the response, needs `web_fetch_20260318` or later. Only the newer version covers both wishes, so the Messages API `tools` entry becomes:

```json
{
  "type": "web_fetch_20260318",
  "name": "web_fetch",
  "use_cache": false,
  "response_inclusion": "excluded"
}
```

Skipping the cache increases latency. On Microsoft Foundry, deployments hosted on Azure support only `web_fetch_20250910` and offer neither control.